**Q: Our margins vary by customer and by job type, plus one odd rule that's hard to describe. How does Claude for Manufacturing record all that?**

Margin rules in the plugin use the JSON shape of the `MFG_MARGIN_RULES` environment variable. It has a `default`, plus `by_customer` and `by_job_type` overrides, and each value is a fraction of price:

```json
{"default":0.32,"by_customer":{"EXAMPLE-AEROSPACE":0.28},"by_job_type":{"prototype":0.45}}
```

This example sets a default of 0.32, with 0.28 for one customer and 0.45 for prototype jobs. Your odd rule is handled differently if it does not fit that shape. It is recorded as you said it and put on the gaps list, onboarding's list of what is still missing, and it is never forced into the JSON.